# Comparing the three leaf workers of the Pitch Agent template

Anthropic's anthropics/financial-services repository on GitHub includes a Pitch Agent managed-agent template that divides its job among three leaf workers, each with its own tools and connectors. A connector here is an MCP connection to a data provider, either CapIQ or Daloopa.

| Leaf worker | Tools | Connectors |
|---|---|---|
| `researcher` | `Read`, `Grep` | CapIQ, Daloopa (read-only) |
| `modeler` | `Read`, `Bash` (sandboxed) | CapIQ, Daloopa (read-only) |
| `deck-writer` | `Read`, `Write`, `Edit` | None |

**What they share.** All three workers have `Read`, and it is the only tool common to them.

**Where `researcher` and `modeler` differ.** Their connector access is identical: both reach CapIQ and Daloopa, and both do so read-only. The difference is the second tool. The `researcher` gets `Grep`, while the `modeler` gets `Bash`, which is sandboxed.

**What sets `deck-writer` apart.** It is the Write-holder, meaning the single worker of the three that holds the `Write` tool. It also has `Edit`. In the connector column it is the opposite of the other two, because it has none. The workers with data connectors therefore lack `Write`, and the worker with `Write` lacks data connectors.

**Why the work is split this way.** The template's README calls the arrangement a task-decomposition split. By its account, the split has less to do with untrusted inputs, since the data comes from the CapIQ and Daloopa MCPs, and more to do with parallelism and artifact isolation.